# Diagnosing a Silent Command Channel in the Zoom Video SDK for Web

The command channel lets participants of one Zoom Video SDK session send each other custom messages. When it appears dead in a browser app, the following questions, drawn from the Web example in the Zoom plugin of Anthropic's knowledge-work-plugins repository, narrow down the cause.

**Is the code calling the right method?** Web obtains the channel through `client.getCommandClient()`. The name `getCmdChannel()` is used by the Linux and Windows native SDKs, not by Web.

**Does `command-channel-status` ever fire?** This event reports changes in the channel's connection, passing true on connection and false on disconnection. When it never fires, check whether `getCommandClient()` was called after joining. Without that call, the channel may never connect and the status event will not fire.

**Were listeners registered too early?** The subsystem behind the channel only becomes active once the session is joined. The example marks this ordering as wrong:

```javascript
await client.init('en-US', 'Global', { patchJsMedia: true });
client.on('command-channel-message', handler);  // WILL NOT RECEIVE MESSAGES
await client.join(topic, jwt, userName);
```

The correct version puts everything after the join:

```javascript
await client.join(topic, jwt, userName);
const cmdClient = client.getCommandClient();
client.on('command-channel-status', (status) => { /* ... */ });
client.on('command-channel-message', (payload) => { /* ... */ });
```

**Was the status true when the command went out?** A value of true is the signal that sending is safe.

**Did the recipient join after the command was sent?** In that case the missing message is expected behavior. The channel does not persist commands, so late joiners never see the ones sent before their arrival.